A backend engineer at a young startup has been asked to connect the product to an AI model and wants to hear how the work went for a company running at high volume. CodeRabbit, a code review platform that processes millions of pull requests monthly with Claude, offers one account. According to Anthropic's case study, the integration process was smooth, and it credits two things: Anthropic's modern SDK architecture and its clear API specifications. An SDK is a software development kit for calling a service from code, and an API specification defines how requests to that service are made. The case study says these let CodeRabbit integrate Claude's capabilities rapidly while maintaining reliable infrastructure and consistent performance at scale. The engineer can report this as CodeRabbit's experience as the case study describes it.